**Help desk reply: "My export only says Private project"**

*Ticket:* I exported spend by project from claude.ai so that I could tag projects through the API. Several rows have no real name, so I can't tell which project is which. What are my options?

*Reply:* The label is expected. The CSV from the spend by project or tag page prints **Private project** instead of the name whenever a project isn't open to your whole organization. The IDs that the project tag endpoints take (these endpoints are in beta, with the header `ce-project-tags-2026-10-09`) are in the **Project ID** column when you group by project.

That export is one of three ways to get a classic project's ID or a batch of IDs:

- **Export CSV** on the spend by project or tag page
- The Claude Enterprise Analytics API, which returns `project_id`
- List projects in the Compliance API, which returns `id`; keep its `read:compliance_user_data` scope on a different key from your tagging key, because it can read every chat, file, and project

If one of the projects was upgraded from classic to the new projects experience, it has two IDs, and no field ties them together. Ask someone who works in the upgraded project for its claude.ai URL. The ID is the part after `/project/`, ending before any question mark.

For a classic project whose ID you still can't obtain, skip the API. A person who can edit the project can apply the tag in claude.ai.